A frontend designer had the agent build an app with a different toolchain than the suggested React, Vite and Tailwind setup, and now the step that publishes a preview cannot locate the built files. This is a listed common issue in Anthropic's archived riv2025-long-horizon-coding-agent-demo.

The deploy-preview workflow runs on each push to the `agent-runtime` branch, builds the generated app and deploys it to CloudFront. To find what to deploy, it searches workspace subdirectories for a directory named `dist/`. An app that writes its build output to a differently named directory is missed by that search.

The remedy is to open `.github/workflows/deploy-preview.yml` and update the find pattern to match the app's output directory. Workflow changes in this repository are picked up from `main` by GitHub Actions, so his edit needs no Docker image rebuild or CDK deploy.